**Minimal HCL to enable Claude in an incidents channel**

> Show me a working block: Claude on, custom instructions, one Slack channel.

Use the Claude Tag channel resource from Anthropic's Terraform provider. Slack's own IDs belong in `slack`, while `enabled` and `instructions` belong in `settings`:

```hcl
resource "anthropic_beta_claude_tag_slack_channel" "incidents" {
  slack = {
    workspace_id = "T01ABCD2EFG"
    channel_id   = "C0123456789"
  }

  settings = {
    enabled = true

    instructions = <<-EOT
      Reply in the thread where you were asked.
      State the impact first, then the next step.
    EOT
  }
}
```

Then run `terraform apply`. Should the channel already be set up in Claude Tag (Claude in Slack), this first apply permanently clears stored settings that `settings` doesn't list. The resource works through the Claude Tag API, which is in beta and restricted to Claude Enterprise organizations.